AWS Bedrock and Google Cloud Vertex AI offer Claude as in-tenancy options, meant for organizations whose policy is that data stay within their own cloud environment. Choosing one changes two things: where the organization's data resides and whom it contracts with. An in-tenancy deployment does not by itself switch off safety monitoring.